**What can be changed on a Claude API user profile**

Four things on a user profile (the record of an end-user or other entity that a platform serves) are editable: its access type, the details that the platform states about the entity, its key-value metadata and its name. In the request body these are `access_type`, `external_user_details`, `metadata` and `name`, none of which is required. The request may also carry the optional `anthropic-workspace-id` and `anthropic-version` headers. All of these inputs belong to Update User Profile, reached at `POST /v1/user_profiles/{user_profile_id}`.